Sales reps who want Claude to research accounts and contacts, prepare for calls and follow up on them, write outreach, prospect or produce weekly briefings can use a set of ten skills built for these go-to-market jobs. The skills draw their data from Common Room's MCP server, to which Claude is connected. They ship together as the Common Room plugin, listed among the partner-built plugins in the anthropics/knowledge-work-plugins GitHub repository.